Running `doctor` on the tunnel client of a Claude Enterprise MCP tunnel stack displays how that client connects to Anthropic. It is the test to use after pointing the stack at your network's HTTP forward proxy, which is separate from the stack's own `mcp-proxy`. The Verify connection checks are no substitute. A client that was never given the forward proxy's address goes straight to Anthropic and passes those checks anyway, so they can't tell a proxied connection from a direct one.